**Working in a Linux environment on Windows with Claude Science**

Using the now-closed Claude Science app from a Linux environment on a Windows PC requires WSL 2 (Windows Subsystem for Linux, and WSL 1 won't do), Ubuntu 24.04 or newer, and the Linux command-line version already installed. A Windows browser reaches it through a link beginning with `http://127.0.0.1:8765`, which this Ubuntu terminal command prints:

```bash
claude-science serve --port 8765 --no-browser
```

WSL projects and Windows app projects are kept apart, and WSL isn't a requirement for the Windows app. Access stopped on December 16, 2026, or January 8, 2027 for Enterprise.